RSA is an acceptable key type for the certificate authority (CA) of an MCP tunnel in Claude Enterprise under one certificate option only. With **Your own server certificate**, the CA key may be RSA of 2,048 bits or larger, or ECDSA. With **Your own CA**, RSA is excluded at any size, because that option is ECDSA only and its key can't have a passphrase.